# Platform-by-Platform Reference: Windsor.ai for Social Ads

The Windsor.ai for Social Ads plugin for Claude works with five advertising platforms through Windsor.ai. The entries below give what Windsor.ai's listing says the plugin can create on each platform and which skills analyze and manage its ads. CTR stands for click-through rate, CPC for cost per click and CPM for cost per thousand impressions.

**Meta Ads.** The `facebook-ads` skill analyzes and manages Meta Ads, covering both Facebook and Instagram placements. The plugin can create campaigns, ad sets, ads and lead forms, as well as website, lookalike and customer list audiences.

**TikTok Ads.** Campaigns, ad groups and ads can be created.

**LinkedIn Ads.** The `linkedin-ads` skill deals with metrics such as spend, impressions, clicks, CTR, CPC, conversions and leads. The items listed for creation are company list audiences and ads built from existing posts.

**Pinterest Ads.** Analysis and management go through the `pinterest-ads` skill, whose metrics include CPM, reach, frequency, conversions and checkouts.

**Snapchat Ads.** The `snapchat-ads` skill analyzes and manages Snapchat advertising, with metrics that include swipes, swipe-up rate, video views and purchases.

**All five together.** Cross-platform work belongs to the `social-ads-insights` skill, which spans Meta Ads, TikTok Ads, LinkedIn Ads, Pinterest Ads and Snapchat Ads. It reports on paid social performance, ranks it, compares it and shows trends, using measures such as spend, impressions, reach, frequency, clicks and CTR.